Markifact's Bing Webmaster Tools MCP is the name that the Claude marketplace listing for the plugin Bing Webmaster Tools by Markifact gives to the part that carries out actions in Bing Webmaster Tools. According to that listing, it submits URLs and sitemaps, blocks and unblocks URLs, and adds and verifies sites. The listing attaches a condition to these actions: "Every change waits for your approval."